A supply planner opens an exported inventory workbook and sees `#VALUE!` in every calculated cell. In an earlier export the numbers were fine, though a few cells held plain values where he remembered formulas.

Both behaviors come from how the Compliance API's Download Code Artifact Content endpoint exports a Claude Sheet (an Artifact whose `artifact_type` is `claude_sheets`) as an .xlsx file, which it does when the request to `GET /v1/compliance/apps/code/artifacts/{artifact_id}/content` sets `multi_file_format=zip`.

A formula that an .xlsx file cannot hold is written as its result, which accounts for the plain values. If the Sheet's formulas cannot be calculated in time, every formula comes with `#VALUE!` in place of its result. A workbook where all formulas show `#VALUE!` therefore matches the case where calculation did not finish in time, and he should not use that copy for calculated figures.